Oskar, a data analyst, tests a Claude Code plugin that writes a weekly summary to `summary.md`. The file is produced and its text is correct, yet every test case scores zero.

With `claude plugin eval` (Claude Code v2.1.269 or later), this symptom points to what the graders are reading. A grader is a pass/fail check on what Claude produced. Oskar's graders target `files`, which is only the list of created paths, so a check for a phrase inside the summary searches file paths instead of the text.

To grade a file's contents, he uses `{ source: file, path: <path> }`. A `regex` grader takes it as `target`:

```yaml
target: { source: file, path: summary.md }
```

An `llm` grader, where a judge model votes on a rubric, takes it as `focus`:

```yaml
focus: { source: file, path: summary.md }
```